Graham has joined an organization that has the HIPAA configuration applied to its Claude account. At his last job he linked GitHub from the terminal with one command and let Claude work remotely. Here the command isn't usable, and he assumes remote work is ruled out entirely.

Only the command is ruled out for certain. With the HIPAA configuration applied, members can't use `/web-setup`, which sends a local `gh` CLI token to the user's Claude account. Claude Code cloud sessions, the sessions that run on cloud infrastructure, can still become available: an Owner can turn them on once the unified HIPAA configuration is applied.

Graham asks an Owner two questions: whether the unified HIPAA configuration is applied, and whether cloud sessions are on. The other way to connect GitHub for cloud sessions is authorizing the Claude GitHub App during web onboarding.